An advisor reading a household drift analysis meets the Executive Summary first, then the Data Note, then Current Allocation. Three more parts can come after these, in this order: Drift vs. [Reference], Risk & Scenario Analysis and Further reads. Each of those last three is dropped from a run that it does not apply to. This opening sequence is set by `drift-analysis.md`, the template used by the portfolio-rebalance-review skill in Claude for Financial Advisors, a plugin from Anthropic.